Moving back and forth between an editor and a terminal to commit work, run the tests or deal with dependencies pulls a developer away from larger concerns. Each of those chores, including staging changes in git before committing them, can instead be requested in conversation. The tool that takes on this routine work when asked is Claude Code.